One run of a podcast-research agent went off track on Tuesday and scribbled over several saved notes. Its developer began downloading the entire change history of the notes and sifting it in a spreadsheet to find the damage.

The version list of a Claude Managed Agents memory store (public beta) can do the narrowing. A memory version is the immutable snapshot created each time a stored text file changes. The list is paginated and ordered newest-first, and it accepts these filters: `memory_id`, `operation`, `session_id`, `api_key_id`, `created_at_gte` and `created_at_lte`.

For the bad run, `session_id` is the fitting filter, shown here with the Python SDK:

```python
for v in client.beta.memory_stores.memory_versions.list(store.id, session_id=session_id):
    print(f"{v.id}: {v.operation}")
```

Had the developer known only the day, the two `created_at` bounds would limit results to that window. To follow a single file, `memory_id` is the one to use.